Updating app state in response to events is one of the jobs covered by the React Native wrapper for the Zoom Video SDK. In the usage pattern that the Zoom plugin describes, an app handles an event callback and afterwards updates its UI or store. The plugin, a partner-built Claude plugin hosted in Anthropic's knowledge-work-plugins repository on GitHub, credits these event-driven state updates to two names working together: `useSdkEventListener` and `EventType`.